**When Claude Code goes quiet on incoming events**

If Claude was reacting to server events in Claude Code and then stopped, it may have reached its cap of 20 responses with no message from the user, and any new message gets it going again. Another possibility is that the subscription is gone, because running `/clear` or exiting Claude Code ends it. To cancel one on purpose, tell Claude to stop it, or select it in `/tasks` and press `x`. These rules govern subscriptions to MCP (Model Context Protocol) events, a public beta feature in v2.1.345 or later.